**Reference card: egress terms in the `cma-sandboxes` Helm chart**

The `cma-sandboxes` chart runs one pod per session for self-hosted Claude Managed Agents (beta) on your Kubernetes cluster. These entries define how it handles outbound traffic.

**Default mode.** Sandboxes may connect to the public IPv4 internet. Three things are denied: private address ranges, the cloud metadata server, and the entries of `egress.clusterCIDRs`. Clusters outside GKE have no alternative, and neither does GKE when Dataplane V2 is absent.

**`egress.clusterCIDRs`.** Additional addresses of yours that the default policies block, written like `203.0.113.10/32`.

**`egress.mode`.** Setting it to `fqdnGke` turns on host allowlisting. The value requires GKE with Dataplane V2.

**`fqdnGke` mode.** Traffic is confined to port 443 on named hosts. The logic differs from the default: no ranges are blocked, and a listed name opens whichever address it resolves to. Include a host only when you trust its DNS.

**`egress.fqdnGke.hosts`.** The allowlist itself. It must cover each host that agents' commands contact. `api.anthropic.com` belongs on it as well, with one exception: sandboxes that reach the API through a proxy.

**DNS lookups.** A remaining channel in `fqdnGke` mode, since a sandbox can place data inside its queries.

**Node ports.** Ports on which the cluster's own nodes listen. Network policies don't cover them in either mode or on any cluster. The chart's install guide in the `anthropics/anthropic-cli` repository treats them under "Node isolation you own."